**Could someone give me a curl command for listing a service account's workspaces? And do I just drop my Admin API key into it?**

This command calls List Workspaces For Service Account, a beta organization endpoint of the Claude API:

```bash
curl https://api.anthropic.com/v1/organizations/service_accounts/$SERVICE_ACCOUNT_ID/workspaces \
    -H 'anthropic-version: 2026-10-21' \
    -H "Authorization: Bearer $ANTHROPIC_API_KEY"
```

Set `SERVICE_ACCOUNT_ID` to the ID of the service account. Despite its name, the `ANTHROPIC_API_KEY` variable must not hold an Admin API key here, since this endpoint does not accept those. The bearer value has to be an OAuth access token with the `org:admin` scope, obtained from `ant auth login --scope org:admin` or from a workload identity federation rule.